**Q: Got "Agent did not return structured response" in the email-agent demo. Meaning?**

That error comes from `callAgent`, the method that TypeScript listener scripts in the email-agent demo (Anthropic's claude-agent-sdk-demos repository) use to request structured data from a Claude model. The method forces a call to a tool named `respond` and expects its result in a `tool_use` content block. It searches the response for one and throws if there is none:

```typescript
const toolUse = response.content.find((block) => block.type === "tool_use");
if (!toolUse || toolUse.type !== "tool_use") {
  throw new Error("Agent did not return structured response");
}
```

So the message means the response contained no `tool_use` block. If your handler doesn't catch the error, `ListenersManager.checkEvent` catches and logs it, then continues with the other listeners.